A chat-moderation bot for a gaming community sends its Claude requests over aiohttp. Its requirements file lists `httpx-aiohttp`, added long ago so that the SDK's `DefaultAioHttpClient()` would work. While upgrading the `anthropic` Python SDK from 0.x to 1.x, the developer wonders whether that line still has a purpose.

In 1.x the aiohttp transport, the layer that sends requests through aiohttp, ships inside the SDK. The `aiohttp` extra now installs only `aiohttp` itself. A pin on `httpx-aiohttp` that exists solely for `DefaultAioHttpClient()` can therefore be deleted, leaving this:

```text
anthropic[aiohttp]>=1,<2
```

She should first search the code for `httpx_aiohttp` to check that nothing else relies on the package, because the removal applies only when `DefaultAioHttpClient()` was the reason for the pin.